**Plugin Within Plugin**

"Plugin Within Plugin" is a nested structure for Claude Code plugins. It has a single manifest at `.claude-plugin/plugin.json`, a `core/` directory for core functionality, and an `extensions/` directory for optional extensions such as `extension-a/` and `extension-b/`. Each extension contains its own `commands/` and `agents/` directories, as does `core/`. The plugin-structure skill (plugin-dev plugin, anthropics/claude-plugins-official) recommends the pattern for modular functionality, optional features and plugin families.